A release engineer at a small software company runs her builds on Buildkite and has started using an AI coding agent for daily work. Half her team works in Claude Code and the other half in Cursor. She wants skills for their build system that come from the vendor itself, and she does not want to hunt for a separate set for each tool.

The Buildkite plugin in the Claude plugin marketplace answers both wishes. It provides the official Buildkite skills, and they are meant for Claude Code, Cursor, and other AI coding agents, so the same set applies to both halves of her team. She can find it at claude.com/marketplace/plugins/buildkite, where the listing offers a way to install it and a "View source" link to the plugin source.